A marina's berth-booking bot keeps three AWS settings for Claude in separate files: where requests go, what name they are signed under, and which permissions the role holds. Moving from Amazon Bedrock to Claude Platform on AWS, its developer wonders whether three new values must be looked up.

One string, `aws-external-anthropic`, appears in all three:

- **Base URL:** `aws-external-anthropic.{region}.api.aws`, which serves Claude API paths of the form `/v1/{endpoint}`.
- **SigV4 service name**, used when signing requests: `aws-external-anthropic`.
- **IAM action namespace**, the prefix on permission names, as in `aws-external-anthropic:ListAccountRateLimitIncreaseRequests`.

The value being replaced for signing and IAM depends on the old integration. It is `bedrock-mantle` for the `bedrock-mantle` integration, and plain `bedrock` for `bedrock-runtime`. Swapping the prefix doesn't finish the policy, since IAM permissions for Claude Platform on AWS also include two STS actions.